**Who actually runs MuuMuu Domain? I came across it while browsing Claude plugins.**

MuuMuu Domain, also written Muumuu Domain and known in Japanese as ムームードメイン, is a domain registration service operated by GMO Pepabo, Inc. (GMOペパボ株式会社). A domain registration service is where you acquire your own domain name and then manage it. GMO Pepabo is also the publisher of the MuuMuu Domain plugin in the Claude marketplace, so the company that operates the service is the same one that lists the plugin. The listing describes the plugin in both Japanese and English and offers an "Add to Claude" link for connecting it.